An engineering manager reviewing her team's Claude Code usage assumes that a file is paid for once, when Claude opens it. The totals seem higher than that would explain, and she wants a simple way to reason about them.

Nothing in a session gets sent just once. Everything that ends up in the conversation, whether a file Claude read or the output of a command it ran, is sent again on every later turn for the rest of the session. Those re-sends come from the prompt cache, which stores already processed input, so each is cheap. They are not free, though, and they take up room in the context the model has to think around on every turn.

Lydia Hallie's article "Maximizing the value of your Claude Code sessions" reduces the cost model to three quantities: how many tokens end up in the context, how many turns they stay there, and how many contexts run at the same time.